Most financial calculators treat tax brackets, the order of account withdrawals and Social Security timing as independent variables. A person who wants them analyzed together, with their knock-on effects traced across decades, can use Claude Opus 5.5. The model first works through the person's complete set of financial documents as a whole, and only after that synthesis does it start constructing the analysis.